Python's `str.join` produces `TASK_SPECIFIC_INSTRUCTIONS`, the task prompt in Anthropic's Acme Insurance customer support chatbot for the Claude API. The method is called on a string containing one space, so a single space separates each part from the next. It receives a list of five string constants: three blocks of company and product information, the sample conversations, and the conduct rules.

```python
TASK_SPECIFIC_INSTRUCTIONS = " ".join(
    [
        STATIC_GREETINGS_AND_GENERAL,
        STATIC_CAR_INSURANCE,
        STATIC_ELECTRIC_CAR_INSURANCE,
        EXAMPLES,
        ADDITIONAL_GUARDRAILS,
    ]
)
```